**Approval for messages sent to a Claude Code session with bypassed permissions**

A Claude Code session that runs with bypassed permissions does not take a message from another session straight away: the message waits for the user's approval. Sessions that aren't bypassing permissions get their cross-session messages by automatic delivery. This handling dates from Claude Code 2.1.224, which introduced it together with the settings named `crossSessionInbound` and `dialogExpiry`.